Tomás leads product at a software company whose document-review tool runs on Claude. His customers so far are small firms, and before spending time on a new sales channel aimed at large organizations, he wants to know what kind of vendor Anthropic has in mind for it.

The channel is the Claude Marketplace, which features Claude-powered tools for enterprise customers. Anthropic states what it wants in partners: "We're looking for companies building Claude-powered products designed for the security, scale, and compliance needs of enterprise customers." Tomás can check his product against both parts of that description. It needs to be powered by Claude, which his tool is, and it should be designed with enterprise security, scale, and compliance in view. If he thinks it fits, he can apply through the partner waitlist, and Anthropic's team follows up to discuss eligibility.